**The `otlpTracesEnabled` setting (beta)**

`otlpTracesEnabled` is a beta setting that enables OpenTelemetry trace export on third-party deployments of Cowork, in addition to event export. When it is enabled, events emitted while a prompt is processed also carry `trace_id` and `span_id`. These two attributes link the events to the session's trace spans for end-to-end correlation in the observability backend.